**The Klaviyo plugin in the Claude marketplace**

Klaviyo appears in the Claude marketplace as a plugin. Its tagline is "Report, strategize & create with real-time Klaviyo data", and its listing says that users can chat directly with Klaviyo to report, strategize and launch faster.

The listing names four kinds of request a user can make: performance summaries, content and copy, optimization opportunities, and profile insights. According to the listing, the AI answers these requests with the full context of the user's Klaviyo data.

The listing also names the plugin's tools, which are the individual named operations it provides. There are 24 of them. They cover ten areas: account details, campaigns, catalog items, events, metrics, flows, lists, segments, images and profiles.

The areas differ in size. Profiles have six tools and campaigns have five, which makes them the two largest groups. Account details, catalog items and images have one tool each:

- `get_account_details` is the tool for account details.
- `get_catalog_items` is the tool for catalog items.
- `upload_image_from_url` is the tool for images.

Two of these three names begin with `get_`, the most common prefix in the plugin's tool list. `upload_image_from_url` is the only one of the 24 whose name begins with `upload`.